A podcast network's developer requires a producer's confirmation on the call that uploads an episode to the public feed. While that request sat unanswered, the episode appeared anyway, pushed through a different tool that could also write to the feed.

This possibility comes with async tools in Claude Managed Agents, a beta enabled with the `managed-agents-2026-04-01` header. The agent calls tools from scripts and keeps working while a call waits for your confirmation. Before you answer, it can reach the waiting call's goal in another way. The confirmation did its job, since the held call never started, but it holds only that one call.

The developer lists every route to the feed. For each tool that can perform the action, he sets the `always_ask` permission policy or checks the approval in his own code that performs it. A script can act with any credential its calls can use, so he reviews those too.